**I've wired up plenty of chat widgets, and I assumed Entry ID mode was the sensible default for Zoom Virtual Agent on the web. Is that right?**

The Zoom plugin's guidance points the other way. This partner-built Claude plugin, found in Anthropic's knowledge-work-plugins GitHub repository, has a virtual-agent skill whose web reference map comments on two modes. It says Entry ID mode can increase friction and should be used selectively. Campaign mode, by the map's account, supports central admin routing and lower app-code churn, which means fewer changes to your application's code. Entry ID mode is not ruled out; the advice is to be choosy about where you use it. For campaign controls, the map links to https://developers.zoom.us/docs/virtual-agent/web/campaigns/.